The monthly bill for testing a Claude-powered grant proposal reviewer is far above the total in the developer's report. A second model grades every review, but only the reviewer's own tokens were saved, priced by a constant hard-coded in the Python runner.

In the `/claude-api build-eval` layout, the runner does not compute cost. `cost_usd` is derived from each `results.jsonl` row's `model` × `usage`, plus `judge_model` × `judge_usage` when those fields are present. The full viewer does the derivation when it is on disk; otherwise it is done at reporting time. Because the rate follows the model recorded on the row, a model swap cannot carry a stale rate.

The developer should drop the constant and record the two judge fields. Without them, up to half the real cost of a model-graded eval is invisible.